**Go developer here. I planned to chart `WebFetchRequests` next to `WebSearchRequests` to show my agent's browsing activity. Any catch?**

The fetch line will be flat. In the `ServerToolUse` counts (`server_tool_use` in JSON) of a Claude Managed Agents (beta) `session.usage` event, `WebFetchRequests` reads `0`. Web fetch requests aren't metered and carry no per-request charge, so the field says nothing about how many pages were fetched.

`WebSearchRequests` is a real count, and it is priced into the session's list cost per request, at $10 per 1,000 searches. A session showing 30 searches has $0.30 of list cost from them.

C# uses the same names as Go. Java and PHP use `webSearchRequests` and `webFetchRequests`, and the JSON names are `web_search_requests` and `web_fetch_requests`.